`agent.custom_tool_use` joins the `ask` branch of your TypeScript event loop when the Claude Managed Agents session tool runner (`client.beta.sessions.events.toolRunner`) is running beside it. The loop sends the `user.message` and confirms paused calls, custom ones included, but leaves execution of the tool to the runner. `approve` is your own function; answer `deny` when unattended.

```typescript
case "agent.custom_tool_use":
case "agent.tool_use":
case "agent.mcp_tool_use":
  if (event.evaluated_permission === "ask") {
    await client.beta.sessions.events.send(session.id, {
      events: [
        {
          type: "user.tool_confirmation",
          tool_use_id: event.id,
          result: (await approve(event)) ? "allow" : "deny",
        },
      ],
    });
  }
  break;
```